**Q: So I was halfway through a refactor on my open-source project, hit Continue in cloud in Claude Desktop, and Claude acted like my latest work didn't exist. I had even committed some of it! Doesn't it bring my local changes along?**

Not for a public repository. Claude Desktop v20.24353.0, released on 2027-01-05, changed Continue in cloud in Code so that, for public repositories, Claude started in the cloud from what is on GitHub. Your uncommitted changes and your unpushed commits are both left out.

Committing locally isn't enough, since a commit that hasn't been pushed is not on GitHub. Before you use Continue in cloud on a public repository, commit whatever Claude needs and push it.